**Decision guide for MCP client authors: what to trust in a Server Card**

An MCP Server Card is a static, public document that describes a remote server's identity and connection details. SEP-2127 (created 2026-01-21, Final) treats it as advisory, and that status settles most of a client's choices.

**You want to decide whether a user may call a tool.** Do not look to the card. Definitions of primitives (tools, resources, prompts) are deliberately excluded so that no client bases an access-control or safety decision on a static manifest. Connect, then validate primitives with the standard list operations `tools/list`, `resources/list` and `prompts/list`.

**You are weighing the risk of a tampered card.** Cards SHOULD be served over HTTPS with certificate validation. Your client also checks what a card claims against live runtime metadata. Because of that check and the card's advisory role, the main effect of a compromised card falls on discoverability rather than on security.

**You plan to refetch cards often.** Clients SHOULD respect cache headers. Expect throttling too, since servers SHOULD rate-limit their discovery endpoints. The two recommendations together address denial of service.

**You need code to start from.** The choice depends on language and side:

| Implementation | SDK | Server side | Client side |
| - | - | - | - |
| python-sdk#2951 | Python | Constructs and serves cards | Fetches and validates cards |
| go-sdk#1024 | Go | Constructs and serves cards | Not listed |

Of the two, the Python work is the one that addresses a client's job, and it includes Pydantic models for the `ServerCard` shape. Both implementations are experimental.